**Troubleshooting custom MCP tunnel images behind a forward proxy**

These entries apply to MCP tunnels in Claude Enterprise where a forward proxy intercepts TLS and you rebuild `tunnel-gateway` or `tunnel-client` to trust its certificate authority (CA).

**Cosign verified fewer than three artifacts.** Stop, and don't deploy the release. The Helm chart, `tunnel-gateway`, and `tunnel-client` must all pass before you deploy by digest. Once all three pass, copy the release to your private registry if you use one.

**A tool pulled the release without complaint, so it looks verified.** A successful pull or sync proves nothing about signatures. Anthropic signs the chart and both images, but Helm, Argo CD, and Docker never check them. Run cosign 3 or later ahead of each install or upgrade.

**Setup fails on a later run after the setup token was revoked.** Check whether `tunnel-gateway`, which runs the setup component, was left without the forward proxy's CA. When the setup component created a running install's CA, pick the images as though the setup token were still in use. A later setup run can fail otherwise.

**The rendered Helm chart doesn't show your digests.** Look at `values.yaml`. Both `repository` and `digest` belong under `gateway.image` for `tunnel-gateway` and under `tunnel.client.image` for `tunnel-client`, inside the `gateway` and `tunnel` keys already in the file. Also confirm that a pull Secret is listed under `imagePullSecrets` and exists before the deployment. Render again and compare digests.

**Docker Compose isn't using your image.** Open `.env` and confirm that `PROXY_IMAGE` points to your `tunnel-gateway` build and `TUNNEL_CLIENT_IMAGE` to your `tunnel-client` build, each written as `<repository>@<digest>`. Every host also has to be signed in to your registry.